**Fetching or removing one Zoom Mail filter**

When an integration needs a single email filter rather than the whole list, the Zoom Mail API identifies it by appending a filter ID to the filters path, under the base URL `https://api.zoom.us/v2`:

```
/emails/mailboxes/{email}/settings/filters/{filterId}
```

Two methods apply at that address in the endpoint inventory that ships with the Zoom plugin for Claude (anthropics/knowledge-work-plugins). Retrieving the filter is done with `GET`, whose operation ID is `get_email_filter`. Deleting it is done with `DELETE`, whose operation ID is `delete_email_filter`.